A sales analyst named Joy tells her team's briefing agent that she prefers bullet points, and she wants the next session to start with that already known. Her developer asks whether one piece of code is enough.

The guided demo in Anthropic's Agent SDK workshop, built on the Claude Agent SDK in Python, uses two pieces. A tool, which the model calls by choice, lets the agent choose what to remember through `save_memory(category, note)`. A hook, a callback the SDK fires automatically, injects the remembered context.

```python
mcp_servers["memory"] = make_memory_server()
allowed_tools.extend(["mcp__memory__save_memory", "mcp__memory__list_memories"])
hooks = {"UserPromptSubmit": [memory_hook]}
```

The `UserPromptSubmit` hook reads `memory_store.json` and returns the notes as `additionalContext`, which the SDK adds to the system context before each user message is sent. Memory needs both halves: the tool writes and the hook reads. Setting `ENABLE_MEMORY = True` in `config.py` turns them on.